A front-end developer opens the reconciliation dashboard on a machine that cannot reach the web fonts and notices the lettering looks plainer than on a colleague's screen. The page, produced by the tres-recon-gaps skill in the TRES Finance plugin for Claude Code, loads three typefaces from Google Fonts and falls back to system-ui if they are unavailable.

Each font has a role. Syne, at weight 600-700, sets display text and headings. DM Sans, at weight 300-500, sets body and UI text. IBM Plex Mono, at weight 400-500, sets numbers and addresses. The overall look is a dark financial dashboard theme, with a `#0d0f12` background and surface cards in `#13161b`. What the developer is seeing is the system-ui fallback on that dark theme.